An @-reference in Claude Code is the `@` character followed by a file path. Claude pulls the named file directly into context, so there is no need to paste its contents into the prompt. The same syntax works for whole directories. A single prompt can contain more than one reference:

```
the styles in @src/components/Button.tsx look off, check against @docs/design-system.md
```